Yuki, a solo founder, has just added a database helper to Claude Code and is staring at an empty prompt. She is unsure whether she must learn special commands or can simply ask for things.

With the Prisma plugin installed, she interacts with her Postgres databases using natural language prompts. The plugin's marketplace listing offers examples to copy or adapt:

- "Set up this project with a new database in us-east-1"
- "Check my migration status and create a new user preferences table"
- "Create a new database from the most recent backup"
- "Open Prisma Studio and show me the data in my users table"

These requests work as plain sentences because the plugin brings natural language database management to Claude Code, covering provisioning, schema migrations, backups and data browsing in Prisma Studio. Yuki begins with the first one to get her project a database.